Anthropic's context lifecycle comparison took a Claude Sonnet 5 triage agent with prompt caching and input trimming (image resizing and tool search) already on, then added a single lever per setting. It ran on August 19, 2026, with three runs for each setting. On the long variant of the job, the no-lever cost was $1.09 USD a run. The prune, which rewrites oversized search results, cut that by 39%, and compaction cut it by 32%. Context editing added 4%, which counts as no change because movements under 10% are treated that way.